**Granting access when Claude runs through a cloud account**

An agritech team builds a crop-report generator and calls Claude through its cloud provider. A contractor joins to work on the report prompts, and the team lead starts searching for a member list on the Claude side where she can add him.

On a cloud platform, the place to look is the cloud account itself. The account's access controls, such as identity and access management (IAM), determine who can use Claude there. The lead lets the contractor in by granting him access through those controls, and she changes the same controls when the contract ends.

The specifics depend on which cloud the team uses. The API overview page of the Claude documentation lists a page for each platform under "Claude API versus cloud platforms", and her platform's page is the one to follow.